**How do you package Claude's unparseable tool arguments in Python so backslashes and quotes survive the trip back?**

Let the JSON library do the escaping. On the Claude Messages API, the wrapper for invalid streamed tool input is an object with a single key, `{"INVALID_JSON": "<the unparseable input you received>"}`. Serialize it to a string and use that string as the tool result's `content`:

```python
result = {
    "type": "tool_result",
    "tool_use_id": tool_use_id,
    "is_error": True,
    "content": json.dumps({"INVALID_JSON": raw_input}),
}
```

Here `raw_input` is the joined string that failed to parse, and `tool_use_id` identifies the tool call being answered. Concatenating strings by hand would leave the quotes and other special characters in the bad input unescaped. This situation comes up with fine-grained tool streaming, which skips server-side validation. A strict tool call whose block stays open is excluded: omit it from the next request.